On a modest laptop, a crossword publisher's developer uses one number to limit both how many puzzle files Claude may plan to check and how many checks run together. A low value shrinks the plan, and a high one starts everything at once.

Anthropic's orchestration mode example for the Claude API (Python, `claude-opus-5-6`) separates the limits. `MAX_TOTAL_SUBTASKS` caps what the model queues in one call to the Workflow fan-out tool. `MAX_CONCURRENT` (10) caps simultaneous subagents; the PHP port is sequential and ignores it.

```python
subtasks = all_subtasks[:MAX_TOTAL_SUBTASKS]
dropped = len(all_subtasks) - len(subtasks)

with concurrent.futures.ThreadPoolExecutor(max_workers=MAX_CONCURRENT) as pool:
    results = list(pool.map(run_one, subtasks))
```

If anything was cut, the result starts with "(note: N subtasks beyond MAX_TOTAL_SUBTASKS=... were not run; rerun them in a follow-up Workflow call)". The total cap applies per call, so a production harness should also track subagents across the whole session against a hard cap.